If your browser agent should get going on a `navigate` or click call while the rest of Claude's reply is still arriving, set two options on the SDK's tool runner, the helper that loops over Claude's tool calls. With the beta browser toolset in TypeScript, the example run looks like this:

```typescript
const runner = client.beta.messages.toolRunner({
  model: "claude-opus-5-6",
  max_tokens: 1024,
  tools: [browser],
  messages: [{ role: "user", content: "Open example.com" }],
  stream: true,
  runToolsEagerly: true
});
```

The Python equivalents are `stream=True` and `run_tools_eagerly=True`. Anthropic's name for this behavior is early start.